The `zoom-general` skill is the cross-product reference skill of the partner-built Zoom plugin in the GitHub repository anthropics/knowledge-work-plugins, defined in `partner-built/zoom-plugin/skills/general/SKILL.md`. It contains a list titled "Complete Use-Case Index". Each entry links to a guide in the skill's `use-cases/` folder and gives one line on the Zoom integration task that the guide covers, as this entry shows:

```markdown
- [Meeting Bots](use-cases/meeting-bots.md): build bots for meeting join, capture, and real-time analysis.
```